**What an admin can and can't control centrally in Claude Science**

An admin looking for an organization-wide switch for web search, dictation, or telemetry in the Claude Science desktop app won't find one. Central control does exist for memory, skills, connectors, Modal, SSH hosts, model endpoints, the network allowlist for the sandbox, and members' access to Claude Science work saved earlier. Those are all managed in Organization settings. Access to the standalone desktop app ended December 16, 2026, with Enterprise access ending January 8, 2027.